The `max_tokens` limit can be consumed by output that the caller never sees when Claude API structured outputs are in use on Claude Opus 5.6 or Claude Sonnet 5.6. Some generated output is not returned, and even a successful response can contain fewer tool calls than Claude made. Because the unreturned portion can count toward the limit, set `max_tokens` to about twice the output you expect.